An operations lead is writing an internal guide to the plugins her team adds to Claude, and for each one she records the tools it exposes. Next on her list is the AI interviewer the recruiting team asked for.

The Claude marketplace listing for Qode's Tracy AI Interviewer names 14 tools:

```
create_interview
create_top_up_link
get_balance
get_interview
get_open_link
get_results
invite_participants
list_interviews
list_participants
list_templates
set_host_name
set_open_link
suggest_interview
update_interview
```

She can copy those names into the guide exactly. For context, she can add the workflow that the listing describes: Tracy AI Interviewer suggests a title, questions and result fields, the host edits and saves the interview, participants are invited by email or through a public link, and the host asks for results at any time.